A design system in Claude holds an organization's colors, type and components. Once the organization has set it up, deck and design artifacts that Claude builds come out on brand. A skill covers the personal side: a user can put their house style for artifacts in one, including tone, layout habits and words to avoid, so that these preferences don't need repeating in each request.